A new backend developer at a travel booking company, Tomás, has started sending requests to the Claude API. He assumes everything he sends is already feeding Anthropic's model training, so he figures his company is contributing to better models just by being a customer.

His assumption is wrong. By default, Anthropic doesn't train its models on data generated through its commercial products, such as Claude for Work and the Claude API. If Tomás's company wants to contribute, the route is the Development Partner Program, a voluntary opt-in in which an eligible organization lets Anthropic use its Claude Code sessions to improve its services, model training included. The choice is made for the whole organization, and it covers only Claude Code input and output tokens from the first-party Claude API. Zero data retention accounts are not eligible.